Three of my tags mean different things but all post to the same account. Separate rules?

One rule. The tres-erp-rule-suggestions skill in the TRES Finance plugin for Claude Code lists as its first consolidation principle "Group tags by target account, not by purpose." Tags that share the same account become a single rule with multiple tags, whatever each tag represents. The second principle is to start with the most consolidated version, so when Claude designs ERP rules for a Tres Finance organization, the first proposal you see is the minimal rule set. You can then iterate on it with Claude before approving.